Fixing a problem before customers post about it publicly requires a signal that arrives ahead of the reviews. Order behavior is such a signal, running weeks in front of what people write, according to Anthropic's guidance for small business owners who sell through Shopify. On that reasoning, the review-reputation skill in Anthropic's Small Business plugin treats Shopify order patterns as an early reading of sentiment and as the only chance to act while the issue is not yet public.